**Reading `calc(20em / 14)` in the Claude button's styles**

A value such as `calc(20em / 14)` means "20 pixels when the text is 14 pixels." The pattern is `calc(Nem / 14)`, and the sign-in and Linked billing buttons of Claude Platform OAuth, a prerelease Beta Service, use it for their scalable sizes:

```css
gap: calc(10em / 14);
padding: calc(8em / 14) calc(12em / 14);
border-radius: calc(8em / 14);
```

Those values follow the text size, so a resize needs one edit. The developer leaves the size in the `font` line alone and changes only the `font-size` line, whose default is `0.875rem`.